**Q: We pay for the claude.ai Team plan, so the Admin API comes with it, right? I'd like to use it for usage and cost reports.**

It doesn't. Organizations on the claude.ai Team plan have no access to the Admin API. If your company also has a Claude Console organization, you can use the Admin API with that one, and its Admin API credentials work with the Usage and Cost Analytics API (beta) for that Console organization.

Signing up for a personal Console login won't get you there on its own, since an individual Claude Console account can't create an Admin API key. That account first needs an organization, which you set up on the Organization settings page of the Claude Console at `platform.claude.com/settings/organization`.